Loan paperwork at a small art museum describes two separate things: the object and the institution lending it. The registrar's Java tool asks Claude for prefixed keys such as `artworkTitle` and `lenderName`, then regroups them in code.

With structured outputs, where Claude's JSON follows a schema that the Claude Java SDK derives from a class, composition does this grouping. A field whose type is another class turns into a sub-object keyed by the field's name.

```java
static class Artwork {
    public String title;
}

static class Lender {
    public String name;
}

static class Loan {
    public Artwork artwork;
    public Lender lender;
}
```

A schema derived from `Loan` yields:

```json
{
  "artwork": { "title": "Harbor at Dusk" },
  "lender": { "name": "Eastfield Gallery" }
}
```

Declare these as top-level or `static` nested classes, since Jackson, the library that deserializes the reply, cannot instantiate non-static inner classes. Inheritance has the opposite effect and gives flat JSON.